**A `400` caused by a missing header on sign-out**

One reason that an attempt to sign a member out of Claude through the Claude API fails with `400` is a missing beta header. Sign-out is in beta for Claude Enterprise organizations, and no request to `POST /v1/organizations/users/{user_id}/sign_out` is accepted without it. The Sign Out User endpoint expects this line on each call:

```
anthropic-beta: admin-user-sign-out-2026-10-08
```